Gabriel is building a desktop front end for an agent. Users want a list of past conversations to choose from and a way to read old ones, and he has started writing his own parser for the files on disk.

The Claude Agent SDK already exposes functions for both jobs. A session is the conversation history the SDK writes to disk as the agent works. To enumerate the sessions on disk, Gabriel uses `listSessions()` in TypeScript or `list_sessions()` in Python. To read the messages of a session, he uses `getSessionMessages()` in TypeScript or `get_session_messages()` in Python.

These functions are meant for custom session pickers, cleanup logic and transcript viewers. Once a user picks an entry, Gabriel can pass that session's ID to the `resume` option to continue the conversation.